**Matching tunnel ID, domain and image digests on a new host**

Four values carry over from the first Docker Compose host of a Claude Enterprise MCP tunnel to a host you add: the tunnel ID, the tunnel domain, and two image digests. They go in `.env` as `TUNNEL_ID`, `TUNNEL_DOMAIN`, `PROXY_IMAGE` and `TUNNEL_CLIENT_IMAGE`. The final command creates `data` with mode `0700`, owned by user and group `65532`. Use a different install name when `mcp-tunnel` already belongs to a running stack on the host.

```bash
mkdir -p mcp-tunnel/config && cd mcp-tunnel
cat > .env <<'EOF'
TUNNEL_ID=tnl_01...
TUNNEL_DOMAIN=abc123.tunnel.anthropic.com
PROXY_IMAGE=us-docker.pkg.dev/anthropic-public-registry/images/tunnel-gateway@<gateway-digest>
TUNNEL_CLIENT_IMAGE=us-docker.pkg.dev/anthropic-public-registry/images/tunnel-client@<client-digest>
EOF
sudo install -d -m 0700 -o 65532 -g 65532 data
```